`include_default=true` is what you pass to List Workspaces, in the Claude Admin API, to have the default workspace appear in the results. Without it, the endpoint leaves that workspace out. The Claude Console behaves differently: its Workspaces page (`platform.claude.com/settings/workspaces`) lists the default workspace along with the others, and the **ID** column gives each workspace's ID.